"Human oversight scales through intelligent collaboration" is Trend 4 of Anthropic's 2026 Agentic Coding Trends Report. It suggests that perhaps the most valuable capability developments in 2026 will be agents learning when to ask for help rather than blindly attempting every task, and humans stepping in only when required. Such agents would flag areas of uncertainty and elevate decisions with potential business impact. The report says the aim is not removing humans from the process but making human attention count where it matters most.